Having heard how strictly the Anthropic Terraform provider guards compatibility, an outside contributor hesitates to submit a new optional setting. She wants to know which changes are safe.

REVIEW.md in anthropics/terraform-provider-anthropic lists these as not breaking:

- additions: a resource, data source, optional argument, computed attribute or accepted value;
- widened validation;
- required made optional;
- replacement relaxed to an update;
- a deprecation that keeps the behaviour;
- behaviour reachable only through something new;
- a fix for what failed for everyone.

Her optional argument is an addition, so it is on the list. The last item has a limit: a fix that only moves the error earlier belongs instead to the first of the file's two allowed cases, an error moved from apply to plan. That case has conditions, and the pull request has to show that they hold.